An agent session's progress can be followed from GitHub in two places. Commits show up on the `agent-runtime` branch because a post-commit hook and a periodic push loop both push them. The issue itself receives comments at the start of the session and at its completion. LEARNINGS.md, the deployment notes of Anthropic's riv2025-long-horizon-coding-agent-demo (an archived repository built for AWS re:Invent 2025), treats both as observability signals and names `bedrock_entrypoint.py` as the script that posts the comments.